While testing a dependency-upgrade agent for a mobile banking app, a developer launched the program that executes the agent's commands directly on his laptop. He then noticed the agent could list his home directory and reach internal hosts, just as he could.

In self-hosted Claude Managed Agents, that program is a worker, and the agent's `bash` tool is a real shell. It has the permissions of the worker process and the same network access. The worker does nothing to isolate that shell, so anything the worker process can read, change, or connect to is within the agent's reach.

Isolation comes from whatever the worker runs in. The developer should move the worker off his bare laptop: a worker started by hand belongs in a disposable container or VM that holds nothing he needs to protect.